**Our clients send us their own slide templates. Will Claude in PowerPoint work from those, or does it only make decks from nothing?**

It does both. Claude in PowerPoint, which Anthropic launched as a research preview in beta alongside Claude Opus 4.6 on February 5, 2026, puts Claude in the PowerPoint sidebar. It reads your existing layouts, fonts, and masters before creating new work in-line.

Anthropic described three kinds of use: building decks from client templates, making targeted edits to existing slides, and generating a first-pass presentation from scratch. At launch the preview was available to users on a Max, Team, or Enterprise plan.